Two colleagues at a ski-resort lift-pass company both want to change which workspaces send Claude traces to their monitoring tool, and they need different paths. Both use the OpenTelemetry settings page in the Claude Console, where each destination (an endpoint receiving the Claude API's spans) has a row, and the **Workspace** filter matters. The organization admin sets the filter to **All**, clicks the destination, edits its **Workspaces** section and clicks **Save**. The other colleague has the organization's developer role plus the Workspace Admin role in one workspace. He sets the filter to that workspace and opens **More actions** in the destination's row, where he can add that workspace to a **Selected** destination or remove it. On Claude Platform on AWS, the Console has no Workspace Admin role; the IAM policy decides instead.